The volunteer treasurer of a community theater wants to compare next season with and without its biggest sponsor. He has put it off because the bookkeeper hasn't sent the final ledger, and he assumes he needs a file to hand over.

He can start without one. For a side-by-side budget scenario comparison in a Claude chat, there is nothing to upload, because the numbers typed in the prompt are the context. A total figure plus a percentage split across the main categories is enough. He could write that the budget is about $300K, roughly half productions, 35% venue and 15% marketing, and that the sponsor may leave. Approximate figures are fine: what Claude draws is a shape comparison, showing how the scenarios differ from one another, and it is not a budget.